**An effort change from your phone didn't take effect**

You set a new effort level from claude.ai/code or the Claude app, but the Claude Code session on your computer kept its old level. Check whether a level is pinned with `CLAUDE_CODE_EFFORT_LEVEL`, because a pinned level stays in place. If you used the device's effort control, also confirm that your machine runs Claude Code v2.1.234 or later, which that control needs. With no pinned level, Remote Control applies an effort level set from the device, through `/effort` or the effort control, to the local session.